**Handling a served-model mismatch**

A served-model mismatch occurs when the `model` in a Claude API response differs from the model that the eval requested. One difference is allowed: documented alias-to-snapshot resolution. Any other mismatch should fail the attempt loudly. Silent substitution may not surface anywhere else, so a second check applies where the provider exposes usage or billing records: cross-check the eval's aggregate against them once.